`$event->stopReason->type` on a `session.status_idle` event tells a PHP loop why a Claude Managed Agents session (beta SDK namespace) has gone idle. The value `requires_action` means the session is waiting on the client, so the loop has to keep reading the stream. Any other stop reason type is the signal to leave the loop. Both conditions belong in the same test:

```php
// requires_action: waiting on you, keep streaming
if ($event->type === 'session.status_idle' && $event->stopReason->type !== 'requires_action') {
    break;
}
```